In late May 2026, a mobile developer in Osaka realized she had missed the livestream of Anthropic's London developer conference. She wanted to catch up on the talks and find out whether the event would come closer to home.

Anthropic's recap of Code w/ Claude London, dated May 26, 2026, answered both points. Recordings of the London keynote and breakout sessions were available for anyone who had missed the livestream. The recap also said that Code w/ Claude would head to Tokyo next, on June 5–6, and that all Day 1 keynotes and breakout sessions there would be streamed live. She could therefore watch the London recordings right away and follow the first Tokyo day online. Anthropic added that technical tutorials, guides and customer stories inspired by the talks would follow.